`createTable(headers, rows, options)` builds tables in the S&P Global tear-sheet skill. `headers` is a string array, `rows` is an array of string arrays, and `options` may contain `accentHeader` and `fontSize`. The font size defaults to 17, which is 8.5pt. Setting `accentHeader` gives the header row the ACCENT fill 2E75B6 with white text; without it the row gets D6E4F0 fill and black bold text.

```javascript
function createTable(headers, rows, options = {}) {
  const fontSize = options.fontSize || 17; // 8.5pt default
  const headerFill = options.accentHeader ? COLORS.ACCENT : COLORS.TABLE_HEADER_FILL;
  const headerTextColor = options.accentHeader ? COLORS.HEADER_TEXT : "000000";
```